**Q: Which Zoom OAuth flow fits which kind of app?**

The authentication-flows guide in the partner-built Zoom plugin (in Anthropic's knowledge-work-plugins repository) lists four supported flows, each matched to a use case:

- **Server-to-Server OAuth** is for backend automation, bots and integrations.
- **Authorization Code** is for user-facing web apps.
- **Authorization Code + PKCE** is for SPAs (single-page applications) and mobile apps.
- **Device Code** is for TV/IoT devices and CLI (command-line) tools.

By that mapping, a backend bot uses Server-to-Server OAuth, a phone app uses Authorization Code + PKCE, and a terminal utility uses Device Code.